**Q: We moved from chat-only to Claude's unified HIPAA configuration, and the Code tab and Skills vanished. Gone for good?**

No. On this Enterprise plan move they turn off, along with other settings that an Owner can restore on these Organization settings pages:

- Code execution and file creation: Capabilities > Code execution
- Cowork (local mode): Cowork
- The Code tab in Claude Desktop: Claude Code > Desktop
- Dynamic workflows: Capabilities > Dynamic workflows
- Skills, skill creation, and skill sharing: Plugins & skills > Policy
- Organization-distributed plugins: Plugins, distributing each again
- Claude in Chrome: Claude in Chrome
- "Automatically approve" mode, and "Always allow" for connector tools that make changes: Capabilities > Tool approvals

Turning a feature on doesn't change whether your Business Associate Agreement (BAA) covers it.